**Letting Claude work with files in a second folder**

Sometimes the files Claude needs sit outside the directory where Claude Code started, and the right way to grant access depends on timing. If you know before launching, put the path on the command line as `claude --add-dir <path>`. If you realize midway through a session, run the `/add-dir` command. When the folder should stay configured rather than be added by hand each time, list it under `additionalDirectories` in a settings file.